**Two repos, one Claude Managed Agents session. Possible?**

Yes. A Managed Agents session supports multiple GitHub repositories. Put one `github_repository` entry per repo in the `resources` array that you pass to `sessions.create`. Each entry carries its own `url` and `authorization_token`. With the Python SDK (beta namespace), mounting a service and a shared library looks like this:

```python
session = client.beta.sessions.create(
    agent=agent.id,
    environment_id=env_id,
    resources=[
        {
            "type": "github_repository",
            "url": "https://github.com/owner/service",
            "authorization_token": os.environ["GITHUB_TOKEN"],
        },
        {
            "type": "github_repository",
            "url": "https://github.com/owner/shared-lib",
            "authorization_token": os.environ["GITHUB_TOKEN"],
        },
    ],
)
```

Without a `mount_path`, each one is cloned to `/workspace/<repo-name>`. Decide the full set up front, because repositories stay attached for the session's lifetime and a different set means a new session.